A data engineer supporting a finance team wants the raw list of lots waiting to be disposed of, and she has heard that TRES Finance has a field holding it.

The field exists. According to the tres-cost-basis skill in the TRES Finance plugin for Claude Code, `assetRunningQueueFifo` is available on `FifoCostBasisQuery`, but it returns large JSON blobs. The skill therefore counts viewing raw inventory queue details among its limitations.

It names better ways to see the same queue data: the TRES dashboard, or an exported report. `COST_BASIS_STACK_PER_ACCOUNT` groups inventory lots by wallet, and `COST_BASIS_STACK_PER_ASSET` groups them by asset. To get either one, the type is passed as `exportFormat` in the `organizationBalance` query, and the link is presented once the `report` query shows status `"DONE"`.